Nobody has written a single alert rule for the search service that Priya's team launched, and she does not know where to set the limits. When `oncall-init`, the setup skill of the claude-tag-oncall plugin for @Claude in Slack, meets a service with no alert rules, it proposes a starter alert set. Every threshold in that set is marked "(proposed)", so Priya can see which numbers are suggestions. At the close of setup the skill makes two further offers. One is scheduled routines. The other is mining the team's resolved incidents into playbooks with hit and miss counts. The mining is opt-in and sits behind a consent question, so Claude turns past incidents into playbooks only if the team agrees when asked.